The errors `Model not found` and `Deployment not found` from Claude in Microsoft Foundry come with this checklist:

- The model has been deployed.
- The request's `model` value (`Model` in C# and Go) is the deployment name, which defaults to the model ID, for example `claude-opus-5-6`.
- The model or deployment is available in your Azure region.